"Claude Models on Google Cloud (Google managed)" is the name Anthropic's docs give to Claude on Google Cloud Vertex AI. A similarly named product, Claude Models on Google Cloud (Anthropic managed), is a separate platform operated by Anthropic. The word in parentheses is the part to read, because the two have different feature lists. Server-side `fallbacks` shows the gap: Vertex AI does not support it, while the Anthropic-managed platform has it in beta.